The codebase of a spreadsheet add-in contains a lookup table with one row per cloud and model, meant to decide when Claude's long formula sheets can be shown while still being written into a tool. Nobody remembers how the rows were filled in.

For fine-grained tool streaming, the Claude Platform feature that streams tool input without server-side buffering or JSON validation, every row has the same value. The Messages API status is Available for all models on the Claude API; on AWS through Amazon Bedrock, Amazon Bedrock (bedrock-runtime) and Claude Platform on AWS; on Claude Models on Google Cloud, whether Anthropic managed or Google managed; and on Microsoft Foundry.

The team can delete the table and set `eager_input_streaming` to `true` on the user-defined tool in each streaming request. The parse guard stays, because accumulated input can be partial or invalid JSON.